Session event streams connect an application to a session in Claude Managed Agents (beta). Over the stream, the application sends events and streams responses, and it can interrupt or redirect the session while it runs. Permission handling uses these events: the session emits `agent.tool_use`, `agent.mcp_tool_use` or `agent.custom_tool_use` for a tool call, and the application answers a call whose `evaluated_permission` is `ask` by sending a `user.tool_confirmation` event.